A desktop administrator named Tomasz packaged Claude Desktop on third-party (3P) for his company and assumed the install was complete. He then notices the app fetching a second program after installation and wonders whether it has anything to do with the claude.ai history that staff are bringing over.

It does. The program is the Claude CLI binary, the helper program that runs conversations in Claude Desktop on 3P. Every claude.ai import runs through that same binary. Claude Desktop downloads the version it needs separately from the app, and it does so when a user starts a new conversation or task. The exception is an organization that deploys the offline installer. Tomasz hasn't deployed it, so the separate download is expected behavior on his computers, and claude.ai imports depend on it just as conversations do.